Sofia maintains an operations dashboard for a news archive, with a stop button for bulk jobs sent to Claude. She wants the screen to update from whatever comes back when the button is pressed, so she needs to know the shape of the reply.

The beta Cancel a Message Batch endpoint of the Claude API, `POST /v1/messages/batches/{message_batch_id}/cancel`, returns a `BetaMessageBatch` object. An example 200 response carries these fields:

- `id`, such as `msgbatch_013Zva2CMHLNnXjNJJKqJ2EF`
- the timestamps `archived_at`, `cancel_initiated_at`, `created_at`, `ended_at` and `expires_at`
- `processing_status`
- `request_counts`
- `results_url`
- `type`, with the value `"message_batch"`

Her dashboard can show those values directly. A 200 reply does not mean every request was stopped, because in-progress, non-interruptible requests may still complete.